An instructional coach has been asked to lead a professional development day on AI. Her teachers range from pre-K to twelfth grade, and they use several different assistants. She needs material to learn from and material for training others. Anthropic offers AI fluency resources for pK-12 teachers alongside Claude for Teachers. They include AI Fluency courses co-created with Teach For America and a train-the-trainer module co-created with the American Federation of Teachers. The material is model-agnostic, meaning it is not tied to one AI model, which suits a staff with mixed tools. It covers which classroom tasks AI is suited for and how to use AI responsibly with students in mind. Anthropic describes it as practical.